**Worked example: a Get Workspace Member request and its response**

This walk-through follows one call to the Claude API's Get Workspace Member endpoint from the command line to the returned JSON. The shell variables `WORKSPACE_ID`, `USER_ID` and `ANTHROPIC_API_KEY` hold the Workspace's ID, the user's ID and the API key.

```bash
curl https://api.anthropic.com/v1/organizations/workspaces/$WORKSPACE_ID/members/$USER_ID \
    -H 'anthropic-version: 2026-10-21' \
    -H "Authorization: Bearer $ANTHROPIC_API_KEY"
```

The endpoint answers with a `WorkspaceMember` object. Anthropic's example of a response with status 200 looks like this:

```json
{
  "type": "workspace_member",
  "user_id": "user_01WxYzAbCdEfGhJkMnPqRsTu",
  "workspace_id": "wrkspc_01AbCdEfGhJkLmNpQrStUvWx",
  "workspace_role": "workspace_admin"
}
```

Four fields appear in the example, and each answers a different question.

`type` says what kind of object came back. Its value here is `"workspace_member"`, written in lowercase with an underscore, whereas the object's name is spelled `WorkspaceMember`.

`user_id` says whose membership this is. The example value, `user_01WxYzAbCdEfGhJkMnPqRsTu`, opens with the prefix `user_`.

`workspace_id` says which Workspace the membership belongs to. The example value, `wrkspc_01AbCdEfGhJkLmNpQrStUvWx`, begins with `wrkspc_`, so the two IDs in this response can be told apart by their first characters.

`workspace_role` says what role the user has in that Workspace.

Put into words, the example response reports that user `user_01WxYzAbCdEfGhJkMnPqRsTu` is a member of Workspace `wrkspc_01AbCdEfGhJkLmNpQrStUvWx` with the role `workspace_admin`.